**Idempotency of the deny endpoint**

The deny endpoint of the Claude Enterprise Admin API, `POST /v1/organizations/spend_limit_increase_requests/{spend_limit_increase_request_id}/deny`, is idempotent on `denied`. Calling it for a spend limit increase request that has already been denied returns 200 along with the existing resource. The idempotency covers only requests in status `denied`; a request that was already approved is rejected with 400. The API is in public beta and is available to organizations on Enterprise plans with usage credits enabled.